The `schedule` object of a Claude Managed Agents scheduled deployment (beta) defines when the agent's sessions start. It contains `"type": "cron"`, a cron `expression`, and a `timezone`; the C# and Go SDKs name the last two `Expression` and `Timezone`. The finest granularity it supports is the minute level. A Python example:

```python
schedule={
    "type": "cron",
    "expression": "0 20 * * 5",
    "timezone": "America/New_York",
}
```